Production traffic should reach `claude-opus-5-6` only after the migrated Messages API code has been exercised somewhere else first. Whether you are leaving Claude Opus 5.5, an earlier Opus model, or Claude Sonnet 5 or later, the order is the same. Test against Claude Opus 5.6 in a development environment, and cut production over afterward.